A business may ask an AI caller about something that the user's original request never addressed. When that happens, the question goes to the user in the chat, and the answer that the user gives is relayed to the phone call. This is how PlaceCall, the Claude marketplace plugin for calling US businesses, deals with questions outside the request.